Lucía, a QA lead, reads a session transcript and finds that the agent was refused with a 403 when it asked for error details.

In the Sentry autofix quickstart (anthropics/claude-quickstarts), a 403 from Sentry inside a tool result means the grant lacks the skill or the organization rejects user-bound OAuth tokens. The fix is to run `npm run sentry-login` and approve **Inspect Issues & Events** and **Seer**. If the 403 persists, the README's "Known limitations" is the place to look.

The login can also fail in the opposite direction. When the token reports a scope outside `SCOPES` in `src/sentry-login.ts`, the script says Sentry "granted more than this quickstart asked for". It stores nothing, and the old credential is untouched. Lucía should read which scope the message names before widening `SCOPES`.